The `issuer` value in an authorization server metadata document is what a Model Context Protocol (MCP) client checks after retrieving that document. Under the 2026-07-28 MCP specification, clients MUST validate the metadata as RFC 8414 Section 3.3 or OpenID Connect Discovery Section 4.3 requires. The `issuer` MUST be identical to the issuer identifier used to construct the well-known URL, and the client MUST NOT use the metadata if the two differ. A document fetched from `https://attacker.example/.well-known/oauth-authorization-server` that contains `"issuer": "https://honest.example"` MUST be rejected.